**Which `EnvironmentWorker` method claims a work item? I'm writing custom dispatch for a Claude Managed Agents self-hosted environment, and a snippet I was given calls `run_one()`.**

That snippet won't work, since `EnvironmentWorker` has no `run_one()` method. Claiming, which means taking an item from Anthropic's work queue, happens in two places: `.run()`, the always-on loop that continues until cancelled, and the mid-level poller.

`.handle_item()` is not a substitute for claiming. It executes a single item that was claimed beforehand and does no polling. For custom dispatch, split the job in two: one component claims, and `.handle_item()` services the item. An `ant beta:worker poll --on-work` container follows this split, and there `.handle_item()` needs no arguments.